**When, for whom and what: fields of an installation setting**

To learn when an organization or RBAC Group first received a setting for a Plugin, read `created_at`; to learn when that setting most recently changed, read `updated_at`. Both are date-time strings. The holder of the setting is in `target`, the setting itself in `installation_preference`, and the Plugin's ID in `plugin_id`. Together with a `type` fixed at `plugin_installation_setting`, these make up every object in the `data` array of List Plugin Installation Settings, a Claude API Plugins API endpoint for Claude Enterprise organizations.